Findings from a knitting-pattern assistant's history review are scattered over chat threads: a mismatch between two consecutive requests here, a suspicious function there. The app runs on Claude Fable 5.2, and the two maintainers want a spreadsheet that tells them what to do next.

They are auditing for preserved thinking, the Claude API's check that a replayed `thinking` block matches the conversation that produced it. The audit gives one record to every pair-diff verdict, meaning the result of comparing two consecutive requests, and to every code lead that has been confirmed. Each record holds four things:

- the `pattern`, which is the cause in the API's words;
- the site in the code;
- the traffic class it occurs on;
- whether the edit is deliberate or accidental.

The last column picks the fix. Accidental edits are removed, and deliberate ones get an append-only form or, lacking one, are measured and decided.